**My understanding is that the canvas-design skill wants each design idea stated just once in the philosophy document, not hammered over and over. Correct?**

Correct, as far as design aspects go. The canvas-design skill in Anthropic's anthropics/skills repository has an "Avoid redundancy" guideline for the written design philosophy, the aesthetic manifesto Claude produces before making the art. It says each design aspect should be mentioned once, and that Claude should avoid repeating points about color theory, spatial relationships or typographic principles unless adding new depth. Craftsmanship is treated differently: a separate guideline requires the philosophy to stress it multiple times.